**Signing in with Claude: where do the auth request params go, and is `scope` optional?**

There are two places to put them. In a standard authorization request for signing in with Claude (beta), the parameters go in the query string. In a pushed authorization request, they go in the request body instead.

The `scope` parameter is required. It holds one or more of the sign-in scopes, and a typical value is:

```
openid email
```

Make sure `openid` is among them if you want an ID token, which is the token that identifies the person who signed in. The token response includes `id_token` only when the scope includes `openid`, so leaving that scope out means your app gets no ID token.